**Q: We set `inference.model_fallback` to `false` on our self-hosted Claude Managed Agents server. Next month we move to `vertex`. I'd keep the line so fallback stays off, right?**

Remove it before you switch, because only the `anthropic` provider accepts that setting. You also won't need it: with every provider other than `anthropic`, a request that a safety classifier declines already ends the turn with a refusal.

While you remain on `anthropic`, the setting does what you want. Setting `inference.model_fallback` to `false` and applying the change allows only the models that your agents name. A declined request then ends in a refusal instead of being answered by a fallback Claude model.